**When a fallback model picks up a refused Claude stream**

Output that was streamed before a refusal can be carried forward: the fallback model continues from it, provided that the refusal permits continuation. Should the Claude API turn down the request in that form, a single further attempt goes out with the continuation left off. Both steps are handled by the Claude SDKs' beta client-side refusal fallback middleware, such as `betaRefusalFallbackMiddleware()` in TypeScript, which retries on `stop_reason: "refusal"`.